**Four mistaken beliefs about Message Batch results**

The Message Batches API lets Claude API users submit many Messages requests for asynchronous processing. Each request ends with a result type of `succeeded`, `errored`, `canceled` or `expired`. The beliefs below lead to faulty handling of those results.

*"A `succeeded` result always fits my schema."* For requests that use structured outputs, where you supply a schema for the response, the result might in rare cases fail to match it. Look at the message's stop reason before using the content. On models later than Claude 5.5, a stop reason can signal that this has occurred.

*"A `succeeded` result is always a finished turn, so it can wait."* If you use Resumable Messages, the result can be a paused turn. Resuming depends on a resumption token that can expire soon after the batch ends, so check for a pause and resume without delay.

*"I pay for every request I put in the batch."* Requests that never reached the model are not billed. That covers `canceled` requests, where the user canceled the batch before the request could be sent, and `expired` requests, where the batch's 24-hour expiration came first.

*"Every failure can be resent as it is."* Only server errors can be retried directly. An `invalid_request_error` means the request body has to be fixed first. In the Python SDK, where `client` is an `anthropic.Anthropic()` instance and `batch_id` is the batch's `id`, the distinction looks like this:

```python
for result in client.messages.batches.results(batch_id):
    if result.result.type == "errored":
        if result.result.error.error.type == "invalid_request_error":
            print(f"Fix the body of {result.custom_id}")
        else:
            print(f"Retry {result.custom_id}")
```